A developer looking for a way to delete a workspace in the Anthropic Go SDK will not find `Delete` on the beta service `client.Beta.Organization.Workspaces`. What the service provides is archiving, which is a POST rather than a DELETE request, sent to /v1/organizations/workspaces/{workspace_id}/archive. It answers with the `*anthropic.BetaWorkspace` type. The method that does this is `Archive`, and its last argument is `anthropic.BetaOrganizationWorkspaceArchiveParams`.

```go
ws, err := client.Beta.Organization.Workspaces.Archive(ctx, workspaceID, anthropic.BetaOrganizationWorkspaceArchiveParams{})
```